Can Claude Opus 5.6 traffic on Amazon Bedrock be limited to one geography? Only with that geography's prefix in the model ID, and the model is not guaranteed to take it. Verifying the accepted prefixes therefore comes ahead of the switch. Falling back on the standard ID gives different behavior, because its first segment allows AWS to send requests anywhere in the world:

```text
global.anthropic.claude-opus-5-6
```